**Q: Got a 200 from the Claude Enterprise member sign-out call. Are notifications to the stolen phone off now?**

A 200 doesn't tell you that. `POST /v1/organizations/users/{user_id}/sign_out`, a beta Admin API endpoint, removes the push-notification registrations that Claude holds for the person's phones, desktop apps, and browsers. That removal is asynchronous. It usually finishes within a minute, and in rare cases it takes longer.

A second step is also unconfirmed by the 200. The request clears the record of browsers on which the person chose to skip Claude's two-step verification, so the next sign-in on one of those browsers asks for the second step again.